To trace a cloud Cowork session back to the scheduled task that launched it, start from the remote session endpoints of Anthropic's Compliance API, where runs of Cowork scheduled tasks in the cloud are returned as remote sessions. The owner shown on such a session matches the owner of the task. The specific task responsible for the run is named in the session's `scheduled_task_id` field.